A C# request that produces no thinking on Claude Opus 4.7 or Opus 4.8 will run with adaptive thinking on Claude Opus 5, even though its thinking configuration was never touched. The default changed between those versions: the two earlier models read an absent setting as no thinking, and Opus 5 treats it as equivalent to `ThinkingConfigAdaptive`. The setting in question is the Anthropic SDK's `Thinking` property on `MessageCreateParams`.